**Setup steps that prevent two Skills errors**

Running the Claude Skills Cookbook notebooks depends on a configured key and the right request headers. Skipping the step of copying `.env.example` to `.env` and entering the key is what the cookbook says to check for `ValueError: ANTHROPIC_API_KEY not found`. The cookbook also lists the beta headers that Skills require, and it directs anyone not sending them correctly to follow its notebooks when the message reads `Error: Skills feature requires beta header`.

```python
client = Anthropic(
    api_key="your-api-key",
    default_headers={
        "anthropic-beta": "code-execution-2025-08-25,files-api-2025-04-14,skills-2025-10-02"
    }
)
```